Kwame, a freelance front-end developer, is wiring a travel agency's own "Talk to us" button to the support chat, and he also wants to end the chat when a customer logs out. The chat runs on the Zoom Contact Center Campaign SDK, so he needs its method names. According to the Web Reference Map in the Zoom plugin's contact-center skill (in Anthropic's knowledge-work-plugins repository), the Campaign SDK methods are:

```
open()
close()
show()
hide()
endChat()
waitForInit()
waitForReady()
updateUserContext()
```

Kwame's button maps to `open()` and his logout step to `endChat()`. The first four methods share their names with the SDK's `open`, `close`, `show` and `hide` events, so he keeps calls and listeners clearly apart. The map lists names only and points to Zoom's SDK reference for usage.